A Python agent that lets Claude Opus 5.5 place furniture in a desktop floor-plan editor sometimes fails while splitting a position into x and y. The interior design firm's developer finds that those click requests contain no position, and he plans to reject them as malformed.

They are valid. In the computer use toolset (`computer_toolset_20260801`) on the Claude API, `coordinate` is optional for `left_click`, and leaving it out means clicking wherever the cursor already is. The handler checks for `None` before unpacking:

```python
def click(coordinate=None):
    if coordinate is None:
        return "clicked at current cursor"
    x, y = coordinate
    return f"clicked at ({x}, {y})"
```

The caller passes `tool_input.get("coordinate")`, where `tool_input` is the input of Claude's call, so an absent value reaches the function as `None`. This sample only returns strings; his version performs the real click in each branch.